Full transcripts are saved for all eval cases when hill-climbing a Claude-powered app, even though the analyzer proposing changes is handed just those from the train split. For the starting run, each repetition (rep) of a case gets its own transcript file named `traces/<id>_rep<k>.json`. Next to them are a per-variant header, `summary.json`, and `results.jsonl`, which holds a JSON object for each pairing of case and rep. All three live in the `baseline/` folder.